**One of my Etsy listings has an old video that I want to replace, and the new clip is online, not on my laptop. Can Bulk Photo & Video Upload for Etsy handle that?**

According to its Claude marketplace listing, it can. The plugin includes a skill called `add-listing-videos`, which adds a video to an Etsy listing from either the computer or a link. The same skill can swap out the video that a listing already has, which covers your case.

The skill's description says it is meant for times when a seller wants to upload, replace or remove a listing video. It is also intended for a seller who asks what video Etsy accepts.